**Packet capture shows readable tool calls between our tunnel proxy and the MCP server. Did we break something?** I thought a Claude Enterprise MCP tunnel encrypted everything.

That is the expected result with an `http://` route. The tunnel's TLS session runs from Anthropic to your proxy and stops there. The proxy decrypts each request, then forwards it along the route you configured, and an `http://` route leaves that last hop unencrypted. If your network needs encryption past the proxy, change the route to `https://`. Changing the scheme isn't the whole job, because `https://` routes need a CA (certificate authority) setting in the proxy settings as well.